**Decision guide: which token or spend limit fits your Claude setup?**

Start with where the agent runs, then decide whether you need guidance or enforcement.

**Are you building on Claude Managed Agents?** Task budgets, the advisory token allowances for an agentic loop, aren't offered there. Session budgets are the way to cap spend in Managed Agents.

**Are you working in Claude Code or Cowork?** Neither product has task budgets.

**Are you calling the Messages API directly?** Task budgets are available in beta. You need a supported model, for example Claude Opus 5.6, Claude Sonnet 5.6 or Claude Haiku 5.5, and the `task-budgets-2026-03-13` beta header. Then match the goal to the setting:

| Goal | Setting |
| --- | --- |
| Tune how deeply the model reasons on each step | `effort` |
| Tune how much total work happens across the loop | `task_budget` |
| Enforce a ceiling on generated output | `max_tokens` |
| Put a hard cap on cost or latency | `task_budget` together with `max_tokens` |

In the last row, the two settings have separate jobs. The task budget supplies a target for pacing, and `max_tokens` is the absolute ceiling that stops runaway generation. When a response hits that ceiling, it is truncated and carries `stop_reason: "max_tokens"`.

The first two rows aren't alternatives either. Effort tunes depth and the task budget tunes breadth, so a single request can set both inside `output_config`.